**Q: Zoom Meeting SDK, web Component View. Where do UI settings go?**

They go in the `customize` object that you pass to `client.init`. Component View is the npm version of the Zoom Meeting SDK for Web, the one that uses `ZoomMtgEmbedded.createClient()`, and its customization entry point has this shape:

```js
client.init({ customize: { ... } })
```

The Component View UI customization reference in the Zoom plugin for Claude calls `customize.meetingInfo` the most common option. It controls what shows in the "meeting info" surfaces of the SDK's UI. For examples, the reference points to two other files in the plugin: the Customize Object part of `meeting-sdk/web/component-view/SKILL.md` and the Key options snippet in `meeting-sdk/web/SKILL.md`.